An insurance-claims intake tool needs the model to handle tools differently at different steps, and users sometimes attach photos of damage. The developer has kept separate fixed request templates, worried that varying these things would discard a large cached block of tool definitions and instructions on the Claude API.

The workaround is not needed to protect that block. Of the three prompt caching tiers (tools, system, messages), changes to `tool_choice`, to images, or to message content invalidate only the last one. The tools cache and the system cache both stay valid.

So `tool_choice` can be set per request while the tools and system prefix continues to be read from cache. The cost lands on the messages tier, which matters more in a long conversation. The tool definitions themselves must stay unchanged, since editing those invalidates all three tiers.